Jurisdiction and employment type decide whether an offer letter keeps or drops its wording about ending employment. Where it is kept, both sides, the employee and the company, can end the relationship at any time, whether or not there is cause and whether or not advance notice is given. This is the at-will clause, headed Employment At-Will, in the offer letter template used by the job-post-builder skill in Anthropic's Small Business plugin.